Opening a second WebSocket subscription connection to Zoom closes the first, because just 1 may exist at once. An app may hold a maximum of 10 subscriptions, each carrying any number of events, and calls to the subscription API count under the Heavy rate-limit category. The Zoom plugin's rate-limits reference, part of Anthropic's knowledge-work-plugins repository, lists these rules as Zoom's event subscription limits.